An accountant who handles several clients' QuickBooks books may want to move among them without opening a separate chat for each. One conversation with Claude is enough for this, because the user can change clients partway through "with the same role-based access and control." The connector providing this client switching is Intuit Accountant Suite, listed in the Claude marketplace.